# Questions and answers: MCP tool, prompt and agent hooks in Claude Code

Claude Code hooks run handlers automatically when an event fires. Besides shell commands and HTTP endpoints, a handler can be an MCP tool call, a prompt or an agent.

**Can a hook call a tool on one of my MCP servers?**
Yes. A handler with `type: "mcp_tool"` calls a tool on a configured MCP server.

**Can a model make the decision in place of a script?**
A handler with `type: "prompt"` sends a prompt to a Claude model. The evaluation is single-turn, and the decision comes back as JSON.

**My check has to search the codebase before deciding. Which type fits?**
Use `type: "agent"`. It spawns a subagent that can work with tools like Read, Grep and Glob to verify conditions, and returns a decision afterward. Keep in mind that agent hooks are experimental and may change.

**Fifteen prompt and agent hooks match the same event. Do they all start together?**
No. Matching hooks normally run in parallel, but prompt and agent hooks are limited to 12 at a time. Here 12 start, and the other three start as running ones finish.

**Will those three time out while they wait?**
Waiting doesn't use up their time. The `timeout` of a queued hook starts counting at the moment that hook starts.

**I put the same handler in `~/.claude/settings.json` and `.claude/settings.json`. Does it run twice?**
It runs once. Claude Code collapses the same handler defined across several settings files.

**What if a plugin or a skill also ships that handler?**
That copy stays separate from the one in your settings files and isn't merged with it.